A junior engineer lists five dimensions of a heat sink she would like to vary, picks five values for each, and expects a quick batch. That request is 3,125 combinations. The design-space-explore skill in Anthropic's Claude for Manufacturing plugin, which generates variants of an existing Autodesk Fusion model, has an approval gate for this situation: nothing generates until the engineer confirms the variant plan, meaning the parameters, their ranges and the resulting count. Claude shows the count and waits for an explicit yes before the batch runs. The skill calls this its "one real chance to prevent a runaway job," because a live CAD connection generates 3,000 low-value variants exactly as easily as 30 good ones. Seeing 3,125 stated plainly gives her the moment to narrow the plan before anything is built.